Two colleagues in equity research want the same tidy-up done in different places. One has her workbook open in Excel, while the other has only a saved spreadsheet file. They ask whether Claude goes about the work the same way for both.

It uses different tools. Anthropic's clean-data-xls skill, in the financial-analysis plugin of anthropics/financial-services, tells Claude to use Office JS directly when it runs inside Excel as an Office Add-in. Values are read through `range.values`, and formulas for helper columns (adjacent columns that hold the cleaned output) are written through `range.formulas`:

```js
Excel.run(async (context) => {...})
range.formulas = [["=TRIM(A2)"]]
```

The decision between changing cells in place and using a helper column still applies inside Excel. For the colleague with a standalone .xlsx file, the skill tells Claude to use Python with openpyxl.